**When does the customer notification get drafted in Claude for Manufacturing's NCR workflow, and who kicks it off?**

Nobody has to start it. The `ncr-writeup` skill in Anthropic's Claude for Manufacturing plugin tells Claude to produce the draft automatically, as the immediate next output after containment finds parts at a customer. That situation, a nonconforming part reaching a customer, is what the skill calls an escape. Chaining the draft straight off containment means that nobody has to remember it under time pressure, against a clock they are not watching. The skill calls this its single most valuable piece of automation and says it is valuable "precisely because it is boring." Only the drafting is automatic: a quality owner must approve the notification before it leaves.